**Letting a document's layout set the boundaries**

Headers in a markdown file, or paragraphs in another format, already mark natural places to divide a document for Retrieval Augmented Generation (RAG) with Claude on Google Cloud's Vertex AI. Splitting at those points gives very good results as long as the structure is guaranteed to be there. Many documents lack such consistency, though: PDFs, plain text and files uploaded by users may offer no clear markers. The approach that depends on these markers is structure-based chunking.